Mei, a research engineer, likes to look back at Claude Code sessions from years-long projects. Guessing that zero means "never delete", she writes this in `~/.claude/settings.json`:

```json
{
  "cleanupPeriodDays": 0
}
```

That value fails validation. `cleanupPeriodDays` is the number of days Claude Code keeps session transcripts and other application data, and it must be a whole number of at least `1`. Zero does not switch deletion off. For long retention, Mei should enter a large number of days instead, such as `3650`:

```json
{
  "cleanupPeriodDays": 3650
}
```

Without the key, Claude Code uses its default of `30` days. The setting works from any settings file: user, project, local or managed.